With `httpx2.alias_httpx()`, a single call replaces the import edits otherwise needed for `anthropic` Python SDK 1.x, whose HTTP layer is the `httpx` fork `httpx2`. After the call, `import httpx` resolves to `httpx2` and `import httpcore` resolves to `httpcore2` throughout the process, and nothing else needs editing. Two rules are firm. The call must execute before anything imports `httpx` or `httpcore`, and it is for applications only, never for a library's import path.

```python
# first lines of the application's entry point
import httpx2

httpx2.alias_httpx()
```